**Q: Funnel plugin for Claude: how many tools?**

The Funnel listing in the Claude marketplace shows 24 tools. Of those, 13 have names that begin with the prefix `measurement_`, which is just over half of the list. Examples with the prefix are `measurement_get_performance_report`, `measurement_run_forecast_what_if` and `measurement_create_media_plan`. The remaining 11 tools have no such prefix, and they include `list_workspaces`, `query_data`, `search_fields` and `list_guides`. Funnel itself is a plugin for cross-channel marketing analytics, and its listing says that it works across 600+ connectors.